Patching code or adapting it to a particular environment can require Claude to read a file that it could otherwise simply run. Anthropic's plugin-dev toolkit raises this caveat about one kind of bundled resource in Claude Code plugin skills, a kind it otherwise credits with saving tokens, behaving deterministically and being executable without loading into context. That resource is the script, kept in a skill's `scripts/` directory, and both the benefits and the caveat come from plugin-dev's skill-development skill.